On Monday a plumbing contractor asks for a single number and gets a short chat reply. On Tuesday he asks for a list of customers to phone and gets a short reply plus a full page. He wonders why the two answers differ.

Anthropic's small-business plugin follows a rule in its artifact style guide about when to build an artifact, meaning an HTML page. Skills build one when the owner will refer back to the output, print it, hand it to someone else or paste from it. A dashboard, a call sheet, a checklist and a set of recommendations with text to copy all qualify. Skills skip the page for a single number or a one-line answer, because a page around one sentence is noise. The artifact is additive, never a replacement: the owner still gets the short answer in chat, and the page holds the full picture.